A fixed thirty-second sleep sits in the code of a subtitle-editing service. The developer added it after the finished caption files were sometimes missing at the moment the agent stopped working, and every customer now waits through it.

Claude Managed Agents has a known, much shorter gap. Once a session emits `session.status_idle`, the event that marks it as idle, the files that the agent wrote to `/mnt/session/outputs/` need about 1-3 seconds to be indexed before `files.list` shows them. The handling is to list right away and, if nothing comes back, ask again once or twice. In the Python SDK, where these calls live under `client.beta`:

```python
import time

for attempt in range(3):  # first call plus two retries
    files = client.beta.files.list(
        scope_id=session.id,
        betas=["managed-agents-2026-04-01"],
    )
    if files.data:
        break
    time.sleep(2)
```